While writing a thin HTTP wrapper for an incident-response bot, an engineer needs to change a stored secret and also modify the container that holds it. REST habit makes him reach for `PATCH` or `PUT`.

The Claude Managed Agents API uses `POST` for both changes. A vault (a store of credentials that Anthropic manages for the developer) is updated by posting to its own path. A credential (one secret inside the vault) is updated by posting to its nested path.

```
POST /v1/vaults/{vault_id}                               UpdateVault
POST /v1/vaults/{vault_id}/credentials/{credential_id}   UpdateCredential
```

His wrapper must also send an API key, an `anthropic-version` header such as `2026-10-21`, and the beta header `anthropic-beta: managed-agents-2026-04-01`. With the Python SDK, he would call `client.beta.vaults.update` and `client.beta.vaults.credentials.update`.